**Q: Splitting by sentence worked great on our articles, so I assumed it would work on our code and technical docs too. Is it good for everything?**

No. Sentence-based chunking groups whole sentences into each chunk of a RAG (Retrieval Augmented Generation) pipeline. It offers a good balance of context and meaning and works well for most prose, which matches what you saw with the articles. It can struggle, though, with code or technical documents that use periods in unexpected ways. The Python example in the Claude Academy course "Claude with Amazon Bedrock" finds boundaries with `re.split(r"(?<=[.!?])\s+", text)`, so any period followed by whitespace counts as a sentence end. For such files, character-based chunking is the fallback that works with any document type.